`estimatedInputCost` in the TypeScript snippet below is a Claude API request's token count multiplied by the model's price per input token. The count is `input_tokens` from `client.messages.countTokens`. The multiplier `0.000004` applies to `claude-opus-5-6`, priced at $4 per 1M input tokens; a different model needs its own per-token input price. `toFixed(4)` prints four decimal places.

```typescript
const countResponse = await client.messages.countTokens({
  model: "claude-opus-5-6",
  messages: messages,
  system: system,
});

const estimatedInputCost = countResponse.input_tokens * 0.000004; // $4/1M tokens
console.log(`Estimated input cost: $${estimatedInputCost.toFixed(4)}`);
```